Serious vulnerabilities that went unnoticed for years by both traditional tooling and human reviewers can already be found by AI models, according to Anthropic. Because that capability exists now, Anthropic rejects the idea that AI-accelerated threats are only a concern for the future. It makes this point while explaining why agent deployments need a different security approach, in the guide "Zero Trust for AI agents."